A technical lead at a software vendor is building agents that must sign in to his company's own MCP server. He wants an example of another company whose agents do the same thing without sharing a key.

Datadog is one. According to Anthropic's December 8, 2026 announcement, Datadog's agents are built on Claude Managed Agents and use Workload Authorization Grant (WAG) to sign in to Datadog's MCP server and complete tasks for users. WAG is an open standard built on OAuth in which each agent gets its own short-lived credential from its platform and exchanges it at a system's authorization server for an access token. Datadog supports WAG in its MCP server, and an MCP server that accepts WAGs ties every request to a specific agent.